Wen, a data analyst, has spent an afternoon in Claude Code going through months of data. She would like to show the results as a page her colleagues can explore, but she has no wish to build a data pipeline or set up hosting for it.

Artifacts, which Anthropic announced for Claude Code on June 18, 2026, remove that setup. An artifact is a live, shareable web page made from a session's work, and Claude Code builds it using the full context of the session: the codebase, the user's connectors and the conversation itself. Because those materials already exist, Wen does not need to wire up data sources or stand up infrastructure. Anthropic puts the procedure in one sentence: "You ask for a page, and Claude Code builds it from what already exists."